**Q: My understanding is that Anthropic's cyberdefense commitment is really just about helping open-source projects. Correct?**

Open source is only one of three parts. Anthropic's cybersecurity solutions page lists supporting open-source security, defending mission-critical systems, and advocating for policy that backs defenders. The first covers access to capable models, funding for foundations, and responsible disclosure of vulnerabilities that Claude finds. The second involves partnering with organizations responsible for the world's most critical software and infrastructure, including through Project Glasswing and research with Pacific Northwest National Laboratory (PNNL). The third is represented by the policies proposed in Anthropic's Advanced AI Framework.